**`sdk_mcp_tools_list_changed`**

`sdk_mcp_tools_list_changed` is an entry in the `capabilities` array of `SDKSystemMessage`, the system initialization message in the TypeScript Agent SDK. It indicates that a `tools/list_changed` notification from an SDK MCP server makes Claude Code list that server's tools again. As a result, a tool that the server adds mid-session reaches Claude. Claude Code advertises this capability in v2.1.286 or later.